**Q: I think my own plugin can still raise a permission prompt under sec-default, since asking is stricter than allowing. True?**

True, within limits. On Claude Code's `tool.check` event, a person's plugin may ask over an allow or over an ask that names nothing, and its ask stands because it is stricter. It is held, with the notice, over an ask that names a settings rule (`rule`), a classic hook (`hook`), a setting whose own check asked (`setting`), an organization's ask cap on the tool (`ceiling`) or a plugin, and over one a host answers (`e.approver` is `host`). As for any hook's ask, a rule for the whole tool is not kept. A narrower rule the person saves is theirs, but it settles nothing while the hook asks.